**How to Check a Zoom Meeting SDK Signature Endpoint**

These steps follow the Meeting SDK runbook in the partner-built Zoom plugin of Anthropic's knowledge-work-plugins repository. The signature endpoint is the server route from which the frontend obtains the signature for a Zoom Meeting SDK join.

1. **Find where the signature is created.** It should be generated on the server, using the SDK Secret. The SDK Secret must never be exposed in browser code.

2. **Compare the signed values with the join request.** The signature payload carries `meetingNumber` and `role`. Each of them has to match the value in the join request.

3. **Confirm that the frontend can reach the endpoint.** The runbook recommends a same-origin proxy for this. If the app is deployed under a subpath, verify both the fetch URLs and the reverse proxy rewrites.

4. **Test from a terminal.** The runbook supplies two commands, in which `MEETING_SDK_BASE_URL` holds the app's base address:

```bash
# 1) Verify signature endpoint responds with JSON
curl -sS -i "$MEETING_SDK_BASE_URL/api/signature"

# 2) Verify app page is reachable and returns HTML
curl -sS -i "$MEETING_SDK_BASE_URL"
```

The first command should bring back valid JSON from the signature route. The second should bring back the HTML of the app page. A generic 404 or 502 page from either address means that the check has failed.